The `anthropic-java-mcp` package adds the client-side MCP helpers to a project that uses the Anthropic Java SDK. As an add-on artifact, it goes alongside the core `anthropic-java` library rather than replacing it, and the two are declared at one shared version. In Maven, the pair at 3.27.0 is written as follows:

```xml
<dependency>
    <groupId>com.anthropic</groupId>
    <artifactId>anthropic-java</artifactId>
    <version>3.27.0</version>
</dependency>
<dependency>
    <groupId>com.anthropic</groupId>
    <artifactId>anthropic-java-mcp</artifactId>
    <version>3.27.0</version>
</dependency>
```